**Finding the Spend Limits API in each SDK language**

A Claude Enterprise company with services in several languages can reach the Spend Limits API from each of them. The API lets admins read and set members' spend limits and act on requests for higher ones. Confirm the organization type first, because the endpoints serve Claude Enterprise organizations only and are unavailable to Claude Platform (Claude Console) organizations, whichever language makes the call.

All the SDKs place the endpoints in the beta organization namespace. The spelling follows each language's conventions.

| Language or tool | Entry point |
| --- | --- |
| Python | `client.beta.organization.spend_limits` |
| TypeScript | `client.beta.organization.spendLimits` |
| Go and C# | `client.Beta.Organization.SpendLimits` |
| Java | `client.beta().organization().spendLimits()` |
| Rust | `client.beta().organization().spend_limits()` |
| PHP | `$client->beta->organization->spendLimits` |
| `ant` CLI | `ant beta:organization:spend-limits` |

A few contrasts help with recall. Java and Rust both chain method calls, and they differ only in the last name: camel case in Java, snake case in Rust. TypeScript and PHP both end in `spendLimits`, but PHP uses `->` and `$client`. Go and C# capitalize every segment after `client`.

Two behaviors are shared by the SDKs and the CLI. They send the `anthropic-version` header, so the calling code does not add it. They also request further pages while the program goes through the results. The `limit` parameter therefore sets how many items come in one page, not how many come in total. A developer who passes `limit=20` to a Python listing and loops to the end in an organization of 90 members sees all 90, delivered in pages of 20.